A connector in Claude Cowork, meaning a link between Claude and a work system such as Slack or Jira, is set up per tool. The user adds one connector for each tool that Claude should be able to use and authorizes it a single time. From then on, Claude can use that tool in any conversation. A person who wants Claude working in both Slack and Jira would therefore add two connectors and authorize each one once.